**On-call runbook: alerts about Managed Agents workflow runs**

Use this runbook when a monitor fires on `workflow_run.*` events in Claude Managed Agents (beta). These events reach a session's stream when its agent has dynamic workflows turned on.

**Step 1. Find the run.** All three status events include `workflow_run_id`: `workflow_run.status_running`, `workflow_run.status_idle` and `workflow_run.status_ended`. Collect the events that share the ID from the alert.

**Step 2. If the alert is `workflow_run.error`, check the ID.** This event, which includes `error` (`Error` in C# and Go), reports either a run's error or a start that the server refused. When no run was created the ID is `null`. Logs from SDK code may show it as `None` (Python), `nil` (Ruby), `Optional.empty()` (Java) or `""` (Go). In that case there is no run to look up.

**Step 3. Confirm how the run finished.** A run that ends in error gets `workflow_run.error`, with the same error, ahead of `workflow_run.status_ended`. Read the `type` inside the ended event's `result` to learn how it ended.

**Step 4. Treat idle as a pause.** `workflow_run.status_idle` means the run was paused, for example at the session's budget.

**Step 5. Dismiss these false alarms.**
- *Running seen twice.* The event is sent at the start and again on resuming from a pause at the budget.
- *A gap after creation.* The start can come a while after `workflow_run.created`.
- *Idle seen before running.* A run that is idle from the start might report idle first.
- *Missing status after an interrupt.* The pause might not send the idle event, and the resume might not send the running event.